**Q: I keep seeing "thinking" mentioned for Claude. What does it actually do?**

The feature is called extended thinking, and it lets Claude reason step by step before it produces a final response. When extended thinking is enabled, Claude first generates internal reasoning tokens, a sequence often called a chain of thought, and after that it delivers the answer. So a request has two phases: working through the problem, then responding. It exists because some tasks need more than a quick answer. On Claude Opus 5, thinking takes an adaptive form and is on by default, which means Claude decides for itself when to think and how much.